**What happens to people if I delete a custom role?**

They may lose access. On a Claude Enterprise plan, you delete a custom role in Organization settings > Roles by clicking the role's menu button and choosing "Delete role." That strips the role's permissions from every group it was assigned to. Members of those groups then lose whatever the role granted, with one exception: a permission stays if another role in the member's chain, meaning another custom role they receive through their groups, grants it too. For example, someone who gets Claude Code from both the deleted role and a second role keeps Claude Code, while someone who had it only from the deleted role loses it.